**Letting CMEK members run Claude Science code locally or over SSH**

To give members compute on their own computers or SSH machines, an Owner in an organization with customer-managed encryption keys (CMEK) needs a key that isn't limited to some workspaces. For SSH connections, the Owner leaves **SSH** on and enables **Desktop** under **Organization settings > Claude Code**, keeping in mind that its effect extends beyond Claude Science. The first step, though, is on the **Organization settings > Claude Science** page, where a switch that starts off has to be turned on: **Members' computers**.